Claude Design, Claude Slides, Claude Docs, Claude Whiteboards, and Claude Sheets come with every Claude plan, the Free plan included. Anthropic's Claude Design page notes that Claude Whiteboards and Claude Sheets are still rolling out, so some users may not see them yet. On the Free plan, boards can't be shared by link or invite. Paid plans add Claude Data, and Team and Enterprise plans also get Claude Motion.